Winning four months of Claude's Max plan did not change a person's plan permanently. Whatever subscription or plan the winner was on before the win became active again after the four months ran out; a Pro plan user, for example, went back to Pro. This return to the starting plan was how the prize period closed in the Claude 4 Invite Contest, Anthropic's referral sweepstakes for Free, Pro and Max users.